Summer camp sign-up sheets arrive as PDFs, each laid out differently, and the registration app's text extraction returns a jumble that hides which blank belongs to which label. The developer has started guessing positions from word order.

An Agent Skill, a directory of instructions in `SKILL.md` plus bundled scripts, can put Claude's vision capabilities to work here. Inputs that can be rendered as images can be handed to Claude as pictures, which helps with layouts and structures. The instructions could read:

````markdown
## Form layout analysis

1. Convert PDF to images:
   ```bash
   python scripts/pdf_to_images.py form.pdf
   ```

2. Analyze each page image to identify form fields
3. Claude can see field locations and types visually
````

The conversion step is the developer's job: `pdf_to_images.py` has to be written by the Skill's author and bundled with the Skill.